The `tool_choice` argument of `client.messages.create` in the Claude Python SDK can cap a response at one tool call. With type `auto` and `disable_parallel_tool_use` set to `True`, Claude calls at most one tool. Nothing else differs from a standard tool use request. In this example for `claude-opus-5-6`, `tools` is the application's list of tool definitions:

```python
client = Anthropic()

response = client.messages.create(
    model="claude-opus-5-6",
    max_tokens=1024,
    tools=tools,
    tool_choice={"type": "auto", "disable_parallel_tool_use": True},
    messages=[
        {
            "role": "user",
            "content": "What is the weather in San Francisco and New York?",
        }
    ],
)
print(response.content)
```